Six weeks after Rafael scheduled a nightly review agent, his team reorganized the repository. The agent now costs more per run and keeps repeating conclusions about the old layout.

Both symptoms can come from session age. The Claude Cookbook's scheduled repository reviewer, a Python recipe on the Claude Agent SDK, resumes the previous run's session each cycle. A long-lived session gathers context by design, and that context grows cost and can anchor the reviewer on old conclusions.

The remedy is a reset. Rafael deletes `.last_review_session`, the session file kept beside `scheduled_review.py` in the service directory:

```
rm /srv/reviewer/.last_review_session
```

The next run reviews cold, rebuilds the baseline and prints `REVIEW-RUN-COMPLETE: cold` on success. The recipe recommends doing this on a regular schedule: weekly, or whenever the repository changes shape. The cold run falls under `FIRST_RUN_BUDGET_USD`.